**Getting verifiable citations into a Claude memo**

For the citations in a legal research memo to be checkable, the case law and regulatory guidance should come from authoritative content. Claude Cowork reaches outside tools through connectors, which the user adds one per tool while deciding permissions and access. The connector that supplies this legal content is CoCounsel Legal (Thomson Reuters).